# Worked Example: Scoping a Rooftop HVAC Job with proposal-builder

The proposal-builder skill in Anthropic's Small Business plugin illustrates its fallback proposal layout with an HVAC replacement.

**What we'll do.** The skill's test for scope is whether a stranger could tell that the work was completed. "Upgrade the HVAC system" fails. This wording passes: "Replace five rooftop units with Carrier 48TC, reconnect existing ductwork and electrical, haul away old units". Scope states quantities, equipment, locations, and sequence where it matters.

**What's not included.** Here Claude lists whatever a reasonable customer might take to be covered:

```
Not included:
  - Ductwork replacement or modification beyond reconnection
  - Electrical service upgrades, if required by inspection
  - Roof repair or patching beyond the curb penetrations
  - Crane or lift, if roof access proves inadequate (see assumptions)
  - After-hours or weekend labor
```

The skill ranks this as the most valuable part of a proposal, because scope disputes are where service businesses lose money and they start with unwritten items.

**Assumptions.** These are the conditions that the price depends on, written in customer-visible language, each with what happens if it turns out otherwise:

```
This price assumes:
  - Roof access by the existing ladder. If a crane or lift is required, add USD 1,800.
  - Existing electrical service is adequate. If an upgrade is needed, quoted separately.
  - Work performed during normal business hours.
```

The crane appears in both lists: it is excluded in the first and priced in the second. According to the skill, naming the consequence "converts a dispute into a pre-agreed change order."

**Timeline.** Claude then states the start window, the duration and what would move them, such as permit approval, equipment lead time or customer access. The skill warns that a timeline with no listed dependencies is a promise the owner cannot keep.